**My AGENTS.md imports a shared file that lives outside the project folder. Claude Code never asked me to approve it, and the content isn't there. With CLAUDE.md I used to get a prompt. What's going on?**

The two files handle external imports differently. An external import is an `@path` import of a file outside your working directory. When a `CLAUDE.md` contains one, Claude Code asks for your approval as an interactive terminal session starts.

An `AGENTS.md` read through the **Project instructions** setting (v2.1.277 or later) shows no prompt. Its external import loads only if you already approved external imports for that project. Without that earlier approval, the imported file doesn't load, which matches what you're seeing.